**Q: Pull requests stopped getting Claude's automated reviews after we enabled CMEK on Claude Enterprise. Can an owner bring that back, and which Claude Code options can be enabled?**

Code Review is off in an organization that uses customer-managed encryption keys (CMEK), so it doesn't run on pull requests. Claude Code on the web is off as well: members can't start new sessions, even if an owner turns the product on.

Claude Code Desktop is the one an owner can enable. It's off by default, and an owner can turn it on for local sessions. The control is on the Claude Code page (https://claude.ai/admin-settings/claude-code) under **Organization settings** in claude.ai.